**What triggers the appearance of a strict call in the stream?**

Readiness of the first input is the trigger. A developer logging Claude API stream events for a tool with `strict: true` will see the call's block begin at that moment. Seeing it begin is no reason to execute anything, since a call can still end unfinished; execution waits for `message_stop` and the `tool_use` stop reason. The block that opens on first input is the `tool_use` block.